Smart Embed is one of three Zoom Contact Center web integration modes described by the contact-center/web skill in the partner-built Zoom plugin, from Anthropic's knowledge-work-plugins repository. According to the skill, Smart Embed consists of an iframe plus a `postMessage` event contract. The skill's description lists Smart Embed `postMessage` workflows among its uses, and "contact center smart embed" is one of its trigger phrases.